**Q: I hit my Max limit in Claude Code this afternoon, yet I've got $100 of API credit untouched. Why isn't it kicking in?**

That credit is for a different purpose. The monthly API credits included with Max, Ultra, and Team plans exist for building your own apps and agents on the Claude Platform. Interactive Claude Code sessions aren't covered, whether in the terminal, an IDE, desktop, or web, and neither is extra usage once you've reached your plan's limits. The credits also leave those limits unchanged.

Your $100 can be spent on the Claude API (Messages API and Message Batches API), the Playground in the Claude Console, Claude Managed Agents, and the Claude Agent SDK run with an API key from your linked Console organization.